**What's "Agent Mode" in Postman, and is it running on Claude?**

Yes, by default it is. Agent Mode is Postman's AI-native assistant for automating API workflows, and Claude models power it as the default selection. According to Anthropic's case study on Postman, the assistant understands APIs and is able to read, write, and reason across four kinds of material: collections, tests, specs (such as an OpenAPI spec), and code. Postman CEO Abhinav Asthana called Agent Mode "an entirely new way of interfacing with the Postman platform" and said that, given developers' trust of Claude, "it was a natural fit for Claude to be the brains behind this product."